**Q: I'm new to the Claude for Manufacturing plugin. Once its custom-connector skill settles on a way to reach our ERP, does it write down why, or does it go straight to building?**

It writes the reasoning down. The custom-connector skill works down a seven-tier access ladder that runs from a vendor MCP server at the top to a scheduled export at the bottom. At Step 5 of its workflow it tells Claude to record which tier was picked, why, what was ruled out, and on what evidence. The skill's own position is that "the decision record matters more than the code." It gives two reasons: the record is what the next engineer reads, and it stops the same question from being re-litigated three months later.